# Reading a 400 from a Managed Agents session with async tools

A status of 400 covers several unrelated problems when an application uses async tools in Claude Managed Agents (in beta, header `managed-agents-2026-04-01`). The cause is found by asking which request failed and then reading the error code and message.

## The session-creation request failed

Two creation errors share both the status 400 and the error code `async_tools_unsupported`, so only the message separates them.

The wording `does not support async tools` points at a model, and the message names it. Either pick a model that supports async tools or omit the `async_tools` field.

The wording `is not available for this session` points at availability. Async tools aren't offered to this caller or for this session's configuration, or Anthropic has stopped offering them. The remedies are omitting the field or contacting support.

A third creation 400 comes from the request body: the API doesn't accept `"async_tools": null`. Omitting the field or sending `{"type": "disabled"}` creates a session without async tools, and the response then reports `{"type": "disabled"}`.

## A `user.message` event was rejected

Once the session exists, a 400 on a message has other causes. Two of them concern spending and identity.

A session that has reached its budget rejects messages with a 400 until the budget is raised or removed. Budget amounts are in cents, so "500" is $5.

A message sent with a credential that Anthropic issued to the agent's environment, or with one limited to a single session, is also refused. The status here is either 403 or 400, so a handler that looks for credential trouble only under 403 misses some cases. The message has to come from the developer's own application.